`unknown_error` is the `error.type` that a scheduled deployment in Claude Managed Agents (beta) records when a retired model is in use. The model can belong to the agent version the deployment runs, to its advisor, or to an agent that it lists. The next scheduled trigger fails, writes a deployment run with `error.type: "unknown_error"`, and pauses the deployment. Claude Platform on AWS behaves differently: the deployment stays active and records `session_creation_rejected_error` runs.